**So with the PDF Viewer plugin's form filling, Claude always types in the values for me, right?**

Not always. The `/pdf-viewer:fill-form` command in Anthropic's knowledge-work-plugins repository describes two approaches. The user-driven approach suits simple, well-labeled forms: you are prompted to enter the values yourself before the viewer opens. The AI-assisted approach is meant for complex forms, forms with unnamed fields, or situations where Claude already has context for the values. In that mode Claude inspects the fields, works out what each one is, supplies values it can infer or asks you for them, fills the form, and shows you the result to confirm or edit.